**Q: We run a nightly job on the Claude API where every request repeats the same long context. A colleague says we have to choose between the Batch API discount and prompt caching savings. Is that true?**

Your colleague is mistaken: on the Claude API, the two discounts stack. The Batch API is for tasks that aren't time-sensitive, and prompt caching reduces costs for repeated context. Your nightly job fits both descriptions, and using the features together gives significant savings compared to standard API calls.

The price of a cache read differs by model, so estimate your savings with the rates for the model you call. The Batch API discount doesn't apply to Claude Managed Agents sessions, which are stateful and interactive and have no batch mode.